Most emails reaching a meal-kit subscription service are routine, and a few hint that the customer is about to cancel. Claude labels each one, and the developer's test prints a single figure: the share of labels that were correct. That figure stays high even when cancellation hints are missed, because routine emails dominate the set.

For an eval set containing both positives and negatives, the build-eval workflow for Claude-powered apps proposes confusion-matrix metrics rather than accuracy alone:

- Precision is the share of flagged emails that really signal cancellation.
- Recall is the share of real cancellation signals that were flagged.
- Specificity is the share of routine emails correctly left unflagged.

With those three reported, the developer can tell whether a prompt change makes the app miss departing customers or raise false alarms on contented ones.